**Why a remembered number is not good enough for a child's medicine**

The correct amount of an over-the-counter medicine for a child varies with two things: how much the child weighs and which exact product is in hand. Among infants and toddlers, a minor mistake can do real harm. The most reliable place to find the amount is the product's own label. These three points are the rationale written into the Claude Fable 5.2 and Claude Opus 5.6 versions of a system prompt text that directs Claude to the label in place of its memory. Anthropic calls that text the medication dosing block and encloses it in `<medical_guidance>` tags.